**Progress updates from `claude mcp serve`**

`claude mcp serve` was improved in Claude Code 2.1.271 so that a running tool call sends a progress update every 30 seconds.

```
claude mcp serve
```

The updates have two effects. Clients show that the call is still running, and idle timeouts don't abort a long command that prints nothing.